**Q: `CLAUDE_CODE_SUBAGENT_MODEL` overrides the model for every subagent, whatever the agent definition says. Correct?**

Not since Claude Code 2.1.251. That version changed the variable so that it sets the default subagent model rather than overriding everything. Two things take precedence over it: an agent definition's `model:` and an explicit per-spawn model. An agent whose definition names a model uses that model even when `CLAUDE_CODE_SUBAGENT_MODEL` is set.

For a blanket override, a later release, Claude Code 2.1.257, added `CLAUDE_CODE_SUBAGENT_MODEL_FORCE`. It applies `CLAUDE_CODE_SUBAGENT_MODEL` (or the main model) to every subagent, ignoring per-spawn and agent-definition model overrides.